**I've gone through plenty of connector tool lists, and Zoom for Claude seems to have a group prefixed "capabilities." What's in that group?**

There are four capability tools in the Zoom for Claude connector: `capabilities_discover`, `capabilities_describe`, `capabilities_invoke_read`, and `capabilities_invoke_write`. The names suggest a pair for discovering and describing capabilities and a pair for invoking them, with read and write handled by separate tools. The Claude marketplace listing names these tools but doesn't document their inputs or say which capabilities they reach. A similarly named tool, `search_describe_capabilities`, also appears in the connector's tool list, but it begins with `search_` and is distinct from `capabilities_describe`.